The roadmap-update skill in Anthropic's product-management plugin asks that two kinds of revision be kept apart. A "roadmap change" is a strategic reprioritization. A "scope adjustment" is normal execution refinement. The skill draws this distinction as part of its advice on avoiding roadmap whiplash, alongside setting a threshold for change.